**Q: A coworker says the Pipe17 connector for Claude has just one generic tool for order lookups and nothing for shipping. Is that accurate?**

A: That's mistaken. The connector's Claude marketplace listing names several separate tools for orders, fulfillments and shipping in Pipe17, the order management system. For orders, it includes `get-order`, `get-orders`, `get-order-by-external-id` and `get-order-routing`. Fulfillments have three tools: `get-fulfillment`, `get-fulfillments` and `get-fulfillments-by-order`. Shipping is covered by `get-shipments-by-order` and `get-shipping-request`. That makes nine lookup tools across these areas. They sit alongside what the listing says Claude reads from a Pipe17 account, which includes orders, shipments, fulfillments and routing rules.